**Need the Python for computing the hold duration of a `wait` call with Claude async tools.**

Here is the calculation from Anthropic's async tool loop tutorial for the Messages API. `calls` holds the response's `tool_use` blocks, and `limit` is the longest time in seconds that the loop leaves the wait call unanswered:

```python
MAX_WAIT_SECONDS = 600

limit = 0
if all(call.name == "wait" for call in calls):
    limit = MAX_WAIT_SECONDS
    for call in calls:
        timeout = call.input.get("timeout_seconds")
        if isinstance(timeout, int):
            limit = min(limit, timeout)
```

The default is 0, so a response that includes any other tool gets no hold. When every call is `wait`, the limit begins at 600, the same value declared as the wait tool's `max_wait_seconds`. Each integer `timeout_seconds` input can lower it but can't raise it. A missing or non-integer value is ignored.